**How to assemble a report from Zoho Books**

Zoho Books gives document-level reads and has no profit-and-loss, cash-flow or aging report endpoints. The report-builder skill in Anthropic's Small Business plugin therefore builds each metric from lists and has the report say so.

1. **Organisation settings.** `get_organization` returns `country_code`, `currency_code` and `fiscal_year_start_month`, so periods line up with the business's year end.
2. **Invoiced revenue.** Call `list_invoices` for the date range with `response_option=3` to get the summed total. Use `customer_id` for one customer or `item_id` for one item.
3. **Expenses.** Call `list_expenses` for the date range and group on `account_name` or `vendor_name`.
4. **Sales breakdowns.** Group `list_invoices` by `customer_name` or by line `item_name`, and use `list_sales_orders` for orders not yet invoiced.
5. **Receivables aging.** Call `list_invoices` with `status=overdue` and bucket on `due_date`. For each customer's `outstanding_receivable_amount`, call `list_contacts` with `filter_by=Invoice.OverDue`.
6. **Payables.** Combine open `list_purchase_orders` with `list_expenses` filtered to `status=unbilled`. Nothing more is possible, because there is no bill object and no vendor payments.
7. **Cash.** Read `current_balance` for each active account in `list_bank_accounts`. No bank-transaction feed exists, only balances and an `uncategorized_transactions` count per account.
8. **Net income.** Subtract recorded expenses from invoiced revenue and label the figure as exactly that. A true P&L has to come from the Reports export.
9. **Payroll.** Zoho Books cannot supply payroll expense. Take it from the payroll connector (`month-end-prep` Step 5a) or from an export.

The numbering is a checklist, not a sequence of calls, since the skill sends all source calls together in one batch.